HTTP 429 with a `Retry-After` header is the response an authless MCP server sends once a caller's rate-limit bucket runs out. Which bucket applies is decided by comparing the request address, `req.ip`, with Anthropic's CIDR ranges (`160.79.104.0/21`, `153.61.216.0/21`, `2607:6bc0::/48`). Addresses in those ranges draw on the bucket `"anthropic"`, and any other address draws on its own `"ip:<addr>"` bucket. This is the tiered token-bucket pattern from `abuse-protection.md`, shipped with `build-mcp-app` in Anthropic's `mcp-server-dev` plugin.